Claude Cowork goes beyond chat: it lets a person delegate real work to Claude. The Claude Academy course "Introduction to Claude Cowork" calls this idea its throughline and says that everything else it teaches builds on it. The course's closing exercises include setting up memory, scheduling a recurring deliverable, and installing a plugin that matches the user's role.